**GitHub Actions setup steps for running Claude Code evals? Checkout, install, auth.**

The example workflow in Claude Academy's AI-native SDLC playbook handles all three like this:

```yaml
steps:
  - uses: actions/checkout@v4
    with:
      fetch-depth: 0   # each eval starts from an older commit
  - run: npm install -g @anthropic-ai/claude-code
  - name: Run eval suite
    env:
      ANTHROPIC_API_KEY: ${{ secrets.ANTHROPIC_API_KEY }}
```

Keep `fetch-depth: 0` on `actions/checkout@v4`, because each eval (a prompt plus acceptance checks) begins at an older commit. Claude Code is installed globally through npm as `@anthropic-ai/claude-code`. The API key comes from a secret and reaches the suite step as the `ANTHROPIC_API_KEY` environment variable. That step also needs a `run` script that loops over the evals.